One squad at a payments company has worked out how to ship much faster with AI agents, but the knowledge lives in the heads of three people. Their CTO wants the other squads to learn it without scheduling dozens of meetings.

DoorDash co-founder and CTO Andy Fang repeated one recommendation for engineering leaders in his Office Hours interview with Anthropic's Boris Cherny: encourage people to share written artifacts, such as write-ups of what a successful team did. In his opinion this is "the most scalable way to distribute learnings at scale." He pointed to a byproduct as well: the company ends up with artifacts that agents can read. For the payments CTO, Fang's advice means asking the squad to write down its approach and share it, so that both colleagues and AI agents can draw on it.